**Our CI job exports `ANTHROPIC_PROFILE` for every step. One step should send a Claude request to Amazon Bedrock with the `ant` CLI. Is adding a region variable enough?**

Not while that profile is set. The latest version of `ant` targets Bedrock's `bedrock-runtime` endpoint when you set `ANTHROPIC_BEDROCK_REGION` or pass `--bedrock-region`, but several settings outrank the region and can route the request somewhere else. Leave all of these unset in that step:

- `ANTHROPIC_API_KEY` and `ANTHROPIC_AUTH_TOKEN`
- an `ant` profile chosen through `--profile` or `ANTHROPIC_PROFILE`
- Workload Identity Federation variables
- settings for other cloud platforms

Once those are gone, `ant` signs the Bedrock request with credentials from the default AWS credential chain. The one exception is `AWS_BEARER_TOKEN_BEDROCK`: if that variable is set, the default chain isn't what signs the request.